**Question:** We have budget for one upgrade to our Claude legal summarizer. Summary indexed documents or fine-tuning? They sound like rival fixes for the same thing.

**Answer:** They address different problems, so pick by symptom. If the trouble is finding the right material in a large document collection, summary indexed documents fits: it is an advanced retrieval-augmented generation (RAG) approach where Claude summarizes each document and ranks those summaries against the query. If the trouble is the summaries themselves, with missed details or poorly chosen terminology, fine-tuning fits: it retrains Claude on your documents and corrected summaries to improve how it summarizes for your use case. Fine-tuning is currently available only through Amazon Bedrock.